A deal lawyer has a board signing tonight on a merger and is irritated that Claude wants outside counsel involved. She assumes the tool simply cannot handle a document this complex.

The written-consent skill in the corporate-legal plugin of anthropics/claude-for-legal gives a different reason. A consent for a major one-off action that the user wants signed today goes through outside counsel review, in the skill's words, "Not because the plugin can't draft it — because a wrong consent on a major action is a one-way door, and the urgency pressure is exactly when mistakes happen."

The stop message that Claude is told to show makes the same point. It says that a major action combined with same-day signature is when mistakes on a board consent become hardest to unwind, and it offers to draft without marking the result ready to sign.